Organization settings > Claude Security, at claude.ai/admin-settings/claude-security, is the page where Claude Security gets enabled for an organization. The person who enables it must be an owner, and that owner's own seat must include Claude Code. Claude Security is Claude's vulnerability scanning capability for codebases, offered in beta to users on Enterprise plans.